A developmental biologist needs a mass spectrometry expert in another department to join her project, and she has half an hour over coffee to make the case. She planned the project with the scientific-problem-selection skill in Anthropic's bio-research plugin, and its complete workflow, Skill 9 (the Meta-Framework), lists four things to bring to collaborator conversations.

First, she shares the 1-page summary from Skill 8 (Integration). Second, she highlights where the collaborator's expertise fits, using Skill 4, the Parameter Strategy that inventories the project's parameters and marks them as fixed or floating. Third, she shows the risk mitigation plan from Skill 2 (Risk). Fourth, she discusses impact potential from Skill 3 (Impact). Each item draws on an output she already has from the workflow, so her preparation is mainly a matter of choosing the relevant parts.